**Recipe cards for a recipe app: four Claude API snippets in C#**

A cooking app built with Anthropic's C# SDK makes several kinds of call to Claude. Each card below covers one of them and stands on its own.

**Card 1: read a cookbook PDF.** The user message's content is one `List<ContentBlockParam>` that holds both the document block and the question.

```csharp
new UserMessageParam {
    Content = new List<ContentBlockParam> {
        new DocumentBlockParam { Source = new Base64PdfSource { Data = base64String } },
        new TextBlockParam { Text = "List the soups in this PDF" },
    },
}
```

**Card 2: answer a quick substitution question.** Fast mode is turned on by setting `Speed` on `MessageCreateParams`, and the call is the standard `client.Messages.Create`. This card uses `claude-opus-5-5`.

```csharp
var response = await client.Messages.Create(new MessageCreateParams {
    Model = "claude-opus-5-5", MaxTokens = 4096,
    Speed = Speed.Fast,
    Messages = [new UserMessageParam { Content = "What can replace buttermilk?" }],
});
```

**Card 3: cache the house style guide.** Prompt caching applies to a long system prompt when its text block carries `CacheControl`. Keep the explicit `List<TextBlockParam>`, because an array literal has no implicit conversion to `MessageCreateParamsSystem`.

```csharp
System = new List<TextBlockParam> {
    new() { Text = styleGuide, CacheControl = new CacheControlEphemeral() },
},
```

**Card 4: plan a week of meals.** To control the balance between cost and quality, set adaptive thinking together with an effort level, which is nested in `OutputConfig`.

```csharp
Thinking = new ThinkingConfigAdaptive(),
OutputConfig = new OutputConfig { Effort = Effort.High },
```